**Granular OAuth Scopes for Zoom Calendar Events**

Anthropic's knowledge-work-plugins GitHub repository contains a Zoom plugin, at `partner-built/zoom-plugin`, for planning, building and debugging Zoom integrations. Its OAuth skill includes a reference file, `granular-scopes.md`, sourced from Zoom's developer docs at developers.zoom.us/docs/integrations/oauth-scopes-granular/. The file maps Zoom API endpoints to their granular OAuth scopes, which are the permission strings listed for each endpoint, and it covers products including Zoom Calendar, Zoom Clips and Zoom Commerce.

For Zoom Calendar events, the reference gives five basic operations a scope apiece. Getting an event uses `calendar:read:event`, and listing the events on a calendar uses `calendar:read:list_events`. Inserting a new event uses `calendar:write:event`, updating one uses `calendar:update:event`, and deleting one uses `calendar:delete:event`. Each of the five is also listed with an `:admin` variant, such as `calendar:delete:event:admin`.

Four more specialized operations have scopes of their own, again each with an `:admin` variant. Quick adding an event is `calendar:write:quick_add_event`. Moving an event from one calendar to another is `calendar:write:move_event`. Importing an event is `calendar:write:import_event`, and listing all instances of a recurring event is `calendar:read:instance_event`.

Two neighboring endpoints are handled differently from each other. The freebusy endpoint, which queries freebusy information for a set of calendars, has no scope named after it: the reference lists `calendar:read:list_events` or `calendar:read:list_events:admin`, the same pair that lists events. The colors endpoint, which gets the color definitions for calendars and events, does have a dedicated pair, `calendar:read:color` and `calendar:read:color:admin`.